**Claude apps gateway on Cloud Run behind an internal load balancer, models from Google Cloud's Agent Platform. Where do I put the upstream credentials in `gateway.yaml`?**

You leave the credentials block empty. With `auth: {}` on the upstream, Claude apps gateway authenticates through Application Default Credentials (ADC) from the runtime service account. These are the `listen` and `upstreams` blocks from the Google Cloud worked example, which is meant to be adapted and is not a supported production deployment:

```yaml
listen:
  host: 0.0.0.0
  port: 8080
  public_url: https://claude-gateway.internal.example.com
  trusted_proxies: [169.254.0.0/16, <your-proxy-only-subnet-cidr>, <your-load-balancer-ip>]
upstreams:
  - provider: vertex
    region: <your-region>   # one that offers your models, or global
    project_id: <your-project>
    auth: {}
```

The `vertex` provider points at Google Cloud's Agent Platform. Choose `global` for `region`, or a region offering each model your developers use. The `trusted_proxies` values shown are specific to the internal load balancer setup.